**Briefing script: "I updated my phone, so is search covered now?" (Claude Enterprise with CMEK)**

Use this outline for a five-minute talk to members of a Claude Enterprise organization that has a customer-managed encryption key (CMEK), meaning that the organization's own key encrypts data such as chat content.

*Open with the mechanism.* "Certain searches send what you type as part of the request URL. Text in a URL might be recorded in logs that our key doesn't cover."

*Ask everyone to check their app version.* "On an iPhone, Claude for iOS needs to be 1.260916 or later. On Android, Claude for Android needs to be 1.261123 or later. The numbers are different, so use the one for your phone. In versions earlier than those, chat search puts your terms in the URL."

*Say what the update accomplishes.* "After you update, chat search terms stay out of the URL."

*Say what it leaves alone.* "Boxes that look things up by name are a separate case. If you type a member's name, a project name, or an artifact name into one, that text travels in the request URL. The search panel in the side menu of the mobile apps is such a box."

*Expect this follow-up:* "Can I avoid that by using my laptop?" The answer is no for name lookups, which send typed terms in the URL on the web as well as in the apps.

*Expect this one too:* "Does my phone's brand matter?" The operating system decides the cutoff for chat search. An Android phone on a version just above 1.260916 but below 1.261123 still needs the update, whereas an iPhone on 1.260916 already has the fix.